For a quarterly review, a business analyst needs Zoom usage figures covering the whole company, and the developer helping him asks which permission to request.

Reports have their own OAuth scopes, the permissions an app requests during authorization. The scopes reference in the Zoom plugin, a partner-built Claude plugin in the anthropics/knowledge-work-plugins repository, lists two of them. `report:read` views reports and analytics, and `report:master` gives full report access. That table is shorter than those for meetings, users, recordings and webinars, which each list three levels.

The admin versions are `report:read:admin` and `report:master:admin`. The `:admin` suffix extends access from the current user to all users in the account. Since the analyst only wants to view account-wide analytics, `report:read:admin` covers the job.